Follow one security control on the Security posture page. It has no attestation until someone records one, and the Activity Feed of Anthropic's Compliance API calls that step `attested`. A later save that keeps the value is `renewed`, while a save with a different value is `changed`. The attestation can end through a person clearing it, which is `cleared`, or automatically with no person involved, which is `lapsed`. These five strings are the documented values of the `action` field on `org_security_control_attestation_updated` activities.